# Questions and answers: MCP from PHP, Ruby and Rust with the Anthropic SDKs

The Model Context Protocol (MCP) connects applications to servers that offer tools, prompts and resources. Client-side MCP helpers in the Anthropic SDK convert those objects to Claude API types when you manage the MCP connection yourself.

**What does a PHP project install?**
PHP's helpers work with the official MCP PHP SDK. Run `composer require "anthropic-ai/sdk" "guzzlehttp/guzzle:^7" "mcp/sdk"`.

**Which PHP calls do the conversions?**
`BetaMcp::tools($tools, $mcp)` creates Claude API tools for `$client->beta->messages->toolRunner()`, the beta tool runner that executes tools automatically. `BetaMcp::message($message)` converts a prompt message. A resource becomes a content block with `BetaMcp::resourceToContent($resource)` or an uploadable file object with `BetaMcp::resourceToFile($resource)`.

**How is Ruby set up?**
Run `bundle add anthropic mcp`, which brings in the official `mcp` gem. Tools convert with `Anthropic::Mcp.tools(tools, mcp_client)` and prompt messages with `Anthropic::Mcp.message(message)`. The resource helpers are `Anthropic::Mcp.resource_to_contents(resource)` for message content and `Anthropic::Mcp.resource_to_files(resource)` for upload.

**Does the Rust SDK have equivalents?**
It has no client-side MCP helpers. Rust code reaches a remote server's tools by setting the `mcp_servers` API parameter. That parameter belongs to the MCP connector, a Messages API beta feature (header `mcp-client-2026-11-21`), and it needs a matching `mcp_toolset` in `tools`.

**Where does the OAuth token go with the connector?**
Complete the OAuth flow before calling the API, then set `authorization_token` on that server's entry in `mcp_servers`, and refresh the token as needed:

```json
{
  "type": "url",
  "url": "https://example-server.modelcontextprotocol.io/sse",
  "name": "authenticated-server",
  "authorization_token": "YOUR_ACCESS_TOKEN_HERE"
}
```